**A teammate told me self-hosting changes the ZDR answer for Claude Managed Agents. True, or is it ineligible across the board?**

Your teammate is right about one narrow case. Claude Managed Agents (beta) is not eligible for zero data retention (ZDR), and the single exception is self-hosted Managed Agents under Legacy ZDR. Both parts of that exception matter: self-hosted, and Legacy ZDR.

The status applies to the `/v1/agents`, `/v1/sessions` and `/v1/environments` endpoints, and it includes permission policies, the settings that control which tool calls can run. Keep in mind that sessions are stateful resources: their transcripts persist until you delete them.